A team adding prompt caching to a TypeScript service on the Claude API first decides who picks the cached block. If the team is content to let the API choose, it should take the recommended route, automatic caching: a single `cache_control` field written at the top level of the `client.messages.create` request. If the team needs fine-grained control and wants to mark blocks itself, it uses manual cache control, where `cache_control` goes on specific content blocks, such as a text block in the `system` array.